Three things go into a patentability opinion: a search of the prior art, full construction of the claims, and the judgment of a registered patent attorney or agent. That list comes from the notice that Claude is told to place at the top of each invention screen, marking it as a first pass and not an opinion. The notice is part of the `invention-intake` skill in the ip-legal plugin of Anthropic's claude-for-legal repository.